# How to reconcile your server's logs with the Activity Feed

An organization running Inference hooks on Claude Enterprise has two views of the same traffic: the logs of its AI security server, which issues allow or deny verdicts, and the Activity Feed, which is the audit trail on Anthropic's side. These steps line the two up.

1. **Sort the feed's Inference hooks entries by kind.** You can meet configuration changes, denials, circuit breaker trips, and requests that went ahead uninspected because no verdict could be obtained.
2. **Join the denials.** Each denial record carries identifiers for finding the matching record in your own system. For file checks (beta), the feed record says only that it concerned a file, so take anything further from your side of the join.
3. **Note the mode in force.** Uninspected requests are written only while **Enforce verdicts** is on and **Mode** is **Allow the request**. For periods under **Block the request** or **Shadow mode**, failed requests have no individual entries to match.
4. **Group uninspected requests by reason.** `endpoint_timeout` and `endpoint_error` concern the call to your server, the second covering any problem other than a timeout. `internal_error` marks a failure on Anthropic's side.
5. **Set aside file outcomes that never appear.** Three produce no record:
   - a file refused because of its size
   - a file refused with no verdict
   - a file that proceeds because Anthropic can't read whether your organization may use Inference hooks

A user may report a rejected upload that has no feed entry at all. That fits either of the first two cases in step 5 and doesn't indicate a lost record.